Reviewing a colleague's pull request, Ines finds a skill described only as "Provides hook guidance." It feels thin, but she wants a concrete standard to point to.

The skill-development skill in the plugin-dev plugin for Claude Code lists that very line among its bad frontmatter descriptions:

```yaml
description: Use this skill when working with hooks.  # Wrong person, vague
description: Load when user needs hook help.  # Not third person
description: Provides hook guidance.  # No trigger phrases
```

Its good example covers the same subject in third person, quoting requests and naming hook events:

```yaml
description: This skill should be used when the user asks to "create a hook", "add a PreToolUse hook", "validate tool use", "implement prompt-based hooks", or mentions hook events (PreToolUse, PostToolUse, Stop).
```

Ines can say exactly what is missing: trigger phrases, the words a user would say that should activate the skill.